**What changed for Anthropic's consumer users on May 1, 2024**

May 1, 2024 was the effective date of a set of contract changes for people who use Anthropic's consumer services, Claude Pro among them. Anthropic stated that it reviews its terms and policies to keep them protective and clear for users. The document whose revised version began to apply on that date was the Consumer Terms of Service.